Persistent memory for a Claude agent is available directly from the Claude API, in two AWS offerings, and in one Google Cloud offering. The AWS options are Amazon Bedrock and Claude Platform on AWS; the Google option is Claude Models on Google Cloud (Anthropic managed). All four carry beta status. On Claude Platform on AWS and the Google offering, sessions on self-hosted environments are excluded. The feature these platforms share is memory stores, part of Claude Managed Agents.